**Stripe plugin for Claude: what it connects to**

The Stripe plugin is an entry in the Claude plugin marketplace on claude.com, at claude.com/marketplace/plugins/stripe. It connects Claude to Stripe's MCP server. According to its listing, that connection enables AI-assisted payment integration development, so a developer who is building payments on Stripe can do the work with Claude's help.